Something about a hiking-gear advisor's second attempts keeps the caching discount from applying, and reading through logs hasn't shown what. The developer would rather have the API name the problem.

The advisor uses fallback credit, a Claude Platform beta (header `fallback-credit-2026-07-01`, with supported models including `claude-fable-5-2`). A refusal can carry a token, and a retry on another model sends it to avoid paying twice to cache the conversation. For diagnosis, the developer runs a test that sends the token with `mode: "best_effort"` and then reads `reason` in the response. When `usage.fallback_credit.status` is `not_applied`, `reason` names the check that failed, and a corrected retry can often still redeem within 5 minutes.

The test is not free: that request is billed. The `fallback-credit-2026-07-01` beta also has to be on the request whenever the token is sent as an object.